**Q: Facilitator guide lesson in the pK-12 trainer course: where is it, and how long?**

You are looking for "Deck and facilitator guide" in the Claude Academy course "AI Fluency for pK-12 Train the Trainer". It is lesson 3 of 4, and Claude Academy lists its length as 30 minutes. In the course outline, "Deck and facilitator guide" appears under the part named "pK-12 Train the Trainer Kit". The lesson before it is "How to use the kit", and the one after it is "Learner workbook", the fourth and final lesson of the course.